At a retail chain on Claude Enterprise, Tom's habit when a Plugin release goes wrong is to dig out the old files and upload them again, which clutters the history with duplicates.

The Update Plugin endpoint of the Plugins API, `POST /v1/organizations/plugins/{plugin_id}`, removes the need for that, because it selects among versions already stored and creates no new version. The outcome depends on which version he passes as `served_version_id`. An earlier version rolls the Plugin back. A later version starts serving one that was stored without being served. The version already served gets pinned, and members see no change in what they receive.

In all three cases the served version ends up pinned, and pinning cannot currently be undone. The endpoint works on organization-owned Plugins.